**Two MCP servers both named "github" on one agent: allowed?**
*They have different URLs, so I assumed the URL would tell them apart.*

It isn't allowed. In Claude Managed Agents (beta), server names must be unique within the `mcp_servers` array, which is where an agent declares its Model Context Protocol servers. Each `mcp_toolset` in `tools` points to its server by name through `mcp_server_name`. Give the two servers distinct names, such as `github-main` and `github-staging`, and add one `mcp_toolset` for each. Keep the count limit in mind as the list grows, too: a single agent can declare up to 20 MCP servers.